"If a participant lands in the hospital overnight, who is allowed to find out which group they were in, and who gets told afterward?" A medical monitor asks this while reading a draft protocol and finds no answer.

Section 6.3 of the NIH-FDA Phase 2 and 3 protocol template, an asset of the clinical-trial-protocol skill in Anthropic's anthropics/healthcare repository, expects one. The protocol should discuss how randomization codes and blinding are maintained, give the timing and procedures for planned and unplanned breaking of codes, and state when unblinding may occur and who may unblind. It should provide the criteria for breaking the study blind or participant code and discuss the circumstances in which the blind would be broken for one person or for all participants, for example serious adverse events. It must also indicate to whom intentional and unintentional breaking of the blind is reported.